Adding new text after line 12 of a file, or ahead of everything else in it, is a single operation in the Claude API's text editor tool. Claude supplies the file as `path`, the new content as `insert_text` and the line to insert after as `insert_line`, using `0` for the beginning of the file. The application validates `path` against its project root and then performs the edit locally. The command for this is `insert`.